**Shouldn't the call and its result share one message?** *They feel like a single event, so I was going to put `tool_use` and `tool_result` side by side in the assistant turn of my Claude Messages API history.*

They belong in separate messages with different roles. Claude makes the call, so the `tool_use` block stays in the `assistant` message, along with any `thinking` block from that response. Your code supplies the outcome in the next message, whose role is `user`:

```json
{
  "role": "user",
  "content": [
    {
      "type": "tool_result",
      "tool_use_id": "toolu_01T1x1fJ34qAmk2tNTrN7Up6",
      "content": "Morning fog, then sun. High of 64°F, wind 15 mph."
    }
  ]
}
```

For one question and one tool call, the roles run `user` (question), `assistant` (`tool_use`), `user` (`tool_result`).